Show notes from a podcast publishing tool now break off partway through the guest links. The trouble began when the developer removed the fixed reasoning budget from calls to Claude Opus 4.6, and he has been patching it with a second request that says "continue."

Look at `stop_reason` on the cut-off Claude API responses. A value of `max_tokens` means the response reached that limit, which has to leave room for both the thinking and the answer. With adaptive thinking (`thinking.type` set to `"adaptive"`), `budget_tokens` is gone and `output_config.effort` governs how deeply the model thinks. There are two remedies. One is to raise `max_tokens`, giving thinking and answer more space. The other is to lower the effort level, for instance to one below `"high"`. Rerun a sample of real episodes afterward, comparing answer quality, latency and `usage.output_tokens_details.thinking_tokens`.